**Is there a Claude plugin for working with Google Tag Manager? Who makes it?**

Yes. Google Tag Manager by Markifact is a plugin for Claude, listed in the plugin marketplace on claude.com. Markifact makes it, and the listing describes its purpose as auditing, building and publishing Google Tag Manager from inside Claude. Anyone browsing the marketplace by category will find it under two headings, Marketing and APIs. The plugin's name carries both parts of the answer: Google Tag Manager is the product it works on, and Markifact is the developer behind it.